# Managing a telemetry destination's workspace list in the Claude API

Among the beta organization endpoints of the Claude API is a group that concerns the workspace list of a telemetry destination. A destination's workspace list is the set of workspaces recorded against that destination, and three operations manage it: List Telemetry Destination Workspaces, Add a Telemetry Destination Workspace, and Remove a Telemetry Destination Workspace. One of the three reads the list, and the other two change it.

The read operation, List Telemetry Destination Workspaces, uses the GET method:

```
GET /v1/organizations/telemetry_destinations/{destination_id}/workspaces
```

Its path carries a single parameter, `destination_id`, which identifies the telemetry destination whose list is wanted. The operation lists the workspaces on that destination's workspace list, and the order is newest entry first.

The operation that lengthens the list, Add a Telemetry Destination Workspace, uses the POST method on a longer path:

```
POST /v1/organizations/telemetry_destinations/{destination_id}/workspaces/{workspace_id}
```

Two parameters appear here. The `destination_id` names the destination, as it does for the list operation, and the `workspace_id` names the workspace to be added. Each call adds one workspace to the destination's workspace list.

Comparing the two paths shows how the group is arranged. The path that ends in `/workspaces` refers to a destination's list as a whole, so it suits reading. The path that continues to `/workspaces/{workspace_id}` refers to one particular workspace, so it suits a change that affects one entry.